With little time left before the bar, Owen wants to be told which topics are sure to appear so he can skip the rest. He turns on cram mode in the `study-plan` skill, part of the Law Student plugin in Anthropic's claude-for-legal repository, by running `/law-student:study-plan --cram`.

Cram mode does prioritize high-yield topics. It bases that ranking on multi-year bar exam release patterns, meaning how frequently subjects have appeared on the MBE and MEE. A record of past frequency cannot guarantee what the next exam holds, so the skill tells Claude to flag any "this is definitely on the exam" claim with this tag:

```
[UNCERTAIN — past frequency is not a prediction]
```

Owen gets an ordering of where to spend his remaining hours, and any statement of certainty about exam content is to carry that warning.